**Were the admin command and the Compose service renamed in the same release?**

*Old tickets for our self-hosted Claude Managed Agents install mention `cma-onprem-admin` and `cma-onprem`. I need to know which to type if we roll back.*

They changed at different points, so check the release you're returning to:

| Rolling back to | Compose service | Admin command |
| --- | --- | --- |
| 0.14.0 or earlier | `cma-onprem` | `cma-onprem-admin` |
| 0.15.0 | `cma-onprem` | `cma-server-admin` |
| Later than 0.15.0 | `cma-server` | `cma-server-admin` |

The service carried the `cma-onprem` name through 0.15.0, and the command was `cma-onprem-admin` through 0.14.0. Commands that you run in a rollback use the names of the old release.